**Decision guide: does this Claude Managed Agents tool call need an answer from my client?**

Each tool in a Managed Agents session can have a `permission_policy`, and the server records its verdict for an individual call in the `evaluated_permission` field of the tool-use event. Three event types are involved: `agent.tool_use`, `agent.mcp_tool_use` and `agent.custom_tool_use`. Read the verdict, then choose a row.

| Policy and server outcome | `evaluated_permission` | Client action |
|---|---|---|
| `{ type: 'always_ask' }` | `'ask'` | Send `user.tool_confirmation` |
| `{ type: 'auto' }`, server reached no determination | `'ask'` | Send `user.tool_confirmation` |
| `{ type: 'auto' }`, server denied the call | `'deny'` | Send no confirmation |

**If the value is `'ask'`:** the session goes idle and waits for your decision. When the tool is async, the wait applies to that call alone, and an idle event might not follow, so react to the tool-use event itself.

**If the value is `'deny'`:** the decision has already been made. The field `evaluation.evaluated_permission.reason_code` holds `'high_risk'` or `'indeterminate'`, the agent is handed an error tool result, and the session carries on running. A confirmation sent for this call is rejected with a 400.

**If you are tempted to branch on your own configuration:** use the event's verdict instead. Code that looks only for tools you marked `always_ask` overlooks the second row, where an `auto` call also needs you. The test `evaluated_permission === 'ask'` catches both rows.

**If you allow an `agent.custom_tool_use` call:** one job remains. The approval grants permission and executes nothing, so your client must still run the custom tool.